**Retrieval always beats stuffing docs into the prompt, right? I'm about to rip our reference guide out of the system prompt and serve it through a tool.**

Not always. On the Claude API, the answer depends on how often your calls consult the guide. If most of them read it anyway, leaving it in the system prompt with prompt caching turned on is cheaper. Prompt caching lets repeat requests reuse already processed prefix tokens instead of reprocessing them, whereas a lookup tool costs an extra tool turn each time the material is needed.

A retrieval tool wins under two conditions together: the reference material is large, and it is rarely hit. Before you move the guide, look at what share of your requests actually turn on its contents.